Push or pull: both styles work for tracking a rubric-graded outcome in Claude Managed Agents (beta). A client connected to the event stream waits for `span.outcome_evaluation_end`. A client that checks periodically requests `GET /v1/sessions/{session_id}` instead, and sees `pending`, `running` or `evaluating` while no evaluation has completed, then a verdict such as `satisfied` once one has. The field carrying those values on the session is `outcome_evaluations[].result`.